Naming a well-known aesthetic is one way to tell Claude how a frontend should look, since Anthropic credits Claude with a rich understanding of popular themes (November 12, 2025). Anthropic's example requests fantasy-inspired palettes, ornate borders, parchment textures, leather-bound styling, dramatic lighting and medieval-inspired serif typography with embellished headers. It begins by naming the theme:

```
<always_use_rpg_theme>
Always design with RPG aesthetic:
```

The prompt, `<always_use_rpg_theme>`, appears in "Improving frontend design through Skills", where it produces an RPG-themed UI.